Teams that keep runbooks in a GitHub README, issue, pull request, or wiki still need a way to hand readers a Claude Code deep link, even though GitHub removes the URL from any Markdown link that uses the `claude-cli://` scheme. The goal becomes showing the address instead of making it clickable, so each reader can paste it into a browser's address bar and launch the session. Writing the deep link inside a code block achieves this, on GitHub and on other platforms that strip such links.